**What lifts the test-user limit after editing a live Linked billing app**

Linking reopens to every eligible customer once Anthropic approves the pending change to a live Linked billing app. At that point the **Test users** list disappears from the Claude Console, and the $50 USD maximum and other cap rules for testing end. A rejection lifts nothing: new connections still come only from test users, under the same cap rules, and the app's status in the Claude Platform OAuth beta reads **Not approved**.